With 45 records for a day and the default page size of 20, the Claude Code Analytics API needs three requests to deliver everything. The first request names the day in `starting_at` and may set `limit`. Its response reports that more records remain and includes a cursor, which the client passes back in the `page` parameter of the second request; the third follows the same way. The cursor comes from the response field `next_page`, and the field that says whether to continue is `has_more`. Once it reads `false`, the loop ends.